**Q: How do I turn on the ICD-10 lookup in Claude? I use it on my own, but my clinic is also on a Team plan.**

The steps differ for the two situations. As an individual Claude user, you open ICD-10 Codes in the connectors directory and connect it to Claude. On Claude Team and Enterprise plans, an Organization Owner adds it for the team: the owner goes to Organization settings > Connectors, uses the Add button to browse all available connectors, finds ICD-10 Codes, and adds it. In both places, look for the name "ICD-10 Codes". The connector gives Claude access to the 2026 ICD-10-CM diagnosis codes and ICD-10-PCS procedure codes.